Manual extended thinking, configured with an explicit `budget_tokens` value, was removed in Claude Sonnet 5 (`claude-sonnet-5`) at its June 30, 2026 launch. It had already been deprecated on Claude Sonnet 4.6. On Claude Sonnet 5, a Claude API request containing the following setting, where `N` is the token budget, returned a 400 error:

```
thinking: {type: "enabled", budget_tokens: N}
```

Adaptive thinking was on by default for the model.